**Q: Terraform shows `removal_started = true` for one of our External Storage entries. My understanding is that there's no going back from that. Have I got it right?**

You have. In the Anthropic Terraform provider's `anthropic_beta_external_storages` data source, `status.draining.removal_started` is a read-only Boolean that is true once a delete has started removing the storage, and that removal can't be undone.

Two things follow for storage in that position. It can't be attached any longer, and another delete finishes the removal. The attribute belongs to the `draining` block of an item's `status`, where it sits alongside `healthy` and `last_checked_at`. The `active` and `available` blocks don't have it.